One-time setup by the professor, later adjustments to the clinic profile, practice-area guides, structured intake, routine letters and a log of client contact each have a matching skill in one Claude marketplace plugin, Legal Clinic. Setup is handled by `cold-start-interview` and adjustments by `customize`. Guides come from `build-guide`, intake from `client-intake`, letters from `client-letter`, and the contact record from `client-comms-log`.